**Moving a shell-driven agent to another platform**

An agent that has Claude propose shell commands on Microsoft Foundry may later need to run elsewhere. The same capability is stable on the Claude API, on Claude Platform on AWS, and on Amazon Bedrock, including Amazon Bedrock (bedrock-runtime). Claude Models on Google Cloud has it at stable status in both the Anthropic managed and the Google managed forms, and it is stable on Microsoft Foundry as well. The feature with this coverage is the bash tool, `bash_20250124`.